# Questions and Answers on SEP-2577 for MCP SDK Maintainers

SEP-2577, created 2026-04-14, is the Model Context Protocol (MCP) proposal that deprecated Roots (`roots/list`, guidance on which directories or files a server should use), Sampling (`sampling/createMessage`, LLM completions requested through the client) and Logging (`logging/setLevel`, `notifications/message`). It is Final and kept as a historical record; the current specification and changelog take precedence.

**Do SDKs need to repackage these features as extensions?**
No. The SEP considered that route and declined it. Under SEP-2133, the extensions mechanism, an implementation has to act as though an extension does not exist unless it is provided. Adding that behavior to SDKs after the fact, particularly over several protocol versions, was judged complex and error-prone.

**Is there sample code that demonstrates the new behavior?**
There is no new protocol behavior to demonstrate. Because the SEP does nothing beyond marking existing functionality as deprecated, it required no reference implementation.

**Why not delete the features right away, given how few implementations use them?**
They were still in use despite low adoption. The SEP expected immediate removal to disrupt users, owners of clients and servers, and SDK builders, and it preferred a window that lets migration happen at the ecosystem's own pace.

**Does the deprecation create security work?**
The SEP found no new security concerns and rated the overall effect as net positive.

**What is the security argument against Roots?**
Servers learn about the client's filesystem through it. Once the feature is gone, there is less risk that a server uses root information to attempt directory traversal or to open files beyond the intended boundaries.

**And against Logging?**
Very little. Its security implications were described as minimal, and the gain from removing it is a simpler protocol surface area.